The `url` image source in the Claude API TypeScript SDK lets a request reference a picture by its web address. It is written as `source: { type: "url", url: ... }` inside a block of `type: "image"`. A text block follows in the same `content` array and says what Claude should do with the picture.

```typescript
const response = await client.messages.create({
  model: "claude-opus-5-6",
  max_tokens: 16000,
  messages: [
    {
      role: "user",
      content: [
        {
          type: "image",
          source: { type: "url", url: "https://example.com/image.png" },
        },
        { type: "text", text: "Describe this image" },
      ],
    },
  ],
});
```